**Does a cloud provider BAA let PHI go through Enterprise Frontier Safeguards on Bedrock?**

*My understanding is that a Business Associate Agreement with the cloud provider clears protected health information for Enterprise Frontier Safeguards on Amazon Bedrock. Have I got that right?*

That understanding is mistaken. Traffic containing protected health information (PHI) must stay out of Enterprise Frontier Safeguards (EFS) on Amazon Bedrock, which is in beta. A Business Associate Agreement (BAA) with your cloud provider doesn't lift the restriction: with or without one, don't use EFS for requests that include PHI. A separate rule covers a BAA signed with Anthropic. An organization holding that agreement can't currently get EFS on Bedrock at all.